**A streamed block with a start, a stop and no deltas**

A client consuming a streamed response from the Claude API's beta Messages endpoint may see a `content_block_start` event and its matching `content_block_stop` with no deltas for that block. This is the expected pattern for the block that marks a handover from a declining model to a fallback model. For streaming purposes the API treats it the way it treats server-tool content blocks. Its type is `"fallback"` and its object name is `BetaFallbackBlock`.